A data engineer named Tomás noticed that Claude Code sometimes highlights the first entry in the slash command list and sometimes highlights nothing, even when several entries are visible. He wanted to know when he could safely hit `Enter`.

The rule in Claude Code v2.1.236 or later is specific. The top suggestion in the `/` menu is highlighted only when the letters after the slash match a command's name or one of its aliases. The match can begin at the start of the name or at a word within it, and the separators `:`, `_` and `-` are ignored.

So Tomás has a simple check. When a suggestion is highlighted, `Enter` runs it. When nothing is highlighted after a typo, `Enter` submits his text as typed. These highlighting rules require v2.1.236 or later.